**Can I work out a Claude model ID from the model's name? I figured I'd follow the pattern and build the string myself.**

Don't construct it. Claude API requests need an exact model ID, and a guessed or assembled ID that turns out to be incorrect causes an API error. Where a model has an alias, prefer that form; `claude-opus-4-8`, for example, is the alias for Claude Opus 4.8. When you are unsure which IDs exist, ask the Models API, the part of the Claude API that describes the available models. In the Anthropic Python SDK:

```python
for m in client.models.list():
    print(m.id, m.display_name)
```

Copy the `id` value from that output into your request instead of typing one from a remembered naming pattern.